**Q: How should a Zoom meeting bot structure raw recording, and how does it tell which setup step failed?**

Manage the recording lifecycle explicitly. The Meeting SDK Bot (Linux) guide in the partner-built Zoom plugin (anthropics/knowledge-work-plugins) says to treat raw recording as "a capability switch plus media subscriptions." Its sample `RecordingSession` class has a `start()` method and a `stop()` method, and `start()` throws a separate error for each failing step: `recording_controller_unavailable` when there is no controller, `raw_recording_not_permitted` when the permission check fails, and `start_raw_recording_failed` when the start call fails.

```cpp
auto* recordCtrl = meetingService->GetMeetingRecordingController();
if (!recordCtrl) {
    throw std::runtime_error("recording_controller_unavailable");
}

SDKError canRecord = recordCtrl->CanStartRawRecording();
if (canRecord != SDKERR_SUCCESS) {
    throw std::runtime_error("raw_recording_not_permitted");
}

SDKError err = recordCtrl->StartRawRecording();
if (err != SDKERR_SUCCESS) {
    throw std::runtime_error("start_raw_recording_failed");
}
```